**Retrieving Portfolio Data with Claude and FactSet**

Claude Academy teaches financial analysis with Claude as three phases: Retrieve, Analyze and Create. In its portfolio performance review workflow, the Retrieve phase gathers performance and fundamental data for every holding from FactSet. The workflow assumes that the necessary integrations are enabled, and using a provider's data may require a separate subscription or API key from that provider.

The example prompt, written for a concentrated technology portfolio, reads:

```
Using FactSet, retrieve the following for my technology holdings (MSFT, AAPL): total returns for 1-month, 3-month, YTD and 1-year periods, current price and 52-week high/low, latest quarterly revenue and earnings with year-over-year growth rates, forward P/E ratios and consensus analyst ratings, and any recent earnings surprises. These holdings represent 60% of my portfolio with initial investments made in Q1 2024.
```

YTD stands for year-to-date, and P/E is the price-to-earnings ratio. Taken together, the requested items cover four kinds of data: performance metrics, valuation multiples, fundamental growth indicators and forward-looking analyst sentiment.

The prompt's last sentence requests nothing from FactSet. It describes the portfolio, telling Claude what share the two holdings make up (60%) and when the positions were first bought (Q1 2024).

The retrieved returns feed the Analyze phase. There, Claude is asked for the weighted average portfolio return, based on position sizes, for each time period. It is also asked to set each holding's total return against the returns of the NASDAQ-100 index, which serves as the benchmark.